**Worked example: logging a pricing thread to a HubSpot deal**

This walkthrough follows the log-email example from the crm-autopilot skill in Anthropic's small-business plugin. All names and figures are sample data.

A user is viewing a three-message thread titled "Acme Q2 pricing follow-up" and says, "Add this thread to the deal." The words "this thread" tell the skill to take the email path. It reads the thread and picks out the subject, the primary external contact's address (`sarah.lin@acme.com`), and the latest message, sent yesterday at 4:12pm: "Confirmed, 50 seats at USD 360/seat works. Sending the signed SOW Friday."

Next, the skill looks up that address in HubSpot and finds Sarah Lin of Acme Corp. It checks the open deals associated to her and finds exactly one, "Acme Q2 Expansion". With only one open deal, the match is unambiguous and no fuzzy match is required.

The email activity written to the deal carries these values:

- `hs_email_subject`: Acme Q2 pricing follow-up
- `hs_email_text`: "Sarah confirmed 50 seats at USD 360/seat (USD 18K). Signed SOW coming Friday."
- `hs_timestamp`: yesterday, 4:12pm
- Associated contact: Sarah Lin
- Associated deal: Acme Q2 Expansion

The user then receives this report:

> Logged email activity to Acme Q2 Expansion:
> *"Sarah confirmed 50 seats at USD 360/seat (USD 18K). Signed SOW coming Friday."*
> Timestamped yesterday 4:12pm. No contact created — Sarah was already on the deal.
> [HubSpot: Acme Q2 Expansion]

It names the deal, quotes the summary, gives the timestamp, confirms that no contact was created, and closes with a reference to the deal in HubSpot.